**Decision guide: IP allowlisting for Claude Managed Agents**

IP allowlisting is a beta feature under which covered endpoints, including those for agents, sessions and vaults, reject requests from addresses you have not listed. Four questions settle whether it fits a deployment of Claude Managed Agents (also beta).

**Which platform do you use?** For Managed Agents, the allowlist works only on the first-party Claude API.

**Does your traffic leave from fixed public addresses that you control?** If so, consider it. On the covered Managed Agents endpoints it applies to requests made with an API key and to those made with a Workload Identity Federation access token, so a leaked key or token becomes much harder to use there. Home and mobile addresses are a risk, because they can change without notice.

**Can you list every network in the organization?** The setting is organization-wide. An omitted address loses both the covered endpoints and the Claude Console. Gather the public IPv4 and IPv6 addresses or ranges for all networks first, and have an organization admin enter the complete set before saving. Check three groups that are commonly overlooked: servers that send tool results or approvals, self-hosted sandbox workers with the sandboxes they launch, and the people and scripts that stop agents. Leaving them out results in paused sessions, queued or stalled sessions, and sessions that those people cannot interrupt, respectively.

**Is the goal to contain the agent?** Then this is the wrong control. The allowlist governs your requests and not the agents. A session in a cloud environment has no address to add, even when a scheduled deployment launches it, so limit the environment's network as well. Do not count on the allowlist to contain an agent that holds a Claude API key or access token. Keep both away from the agent, even in a vault.